Annika, a technical writer, labels her Claude Code sessions with ticket numbers so she can find them again. Afterwards her terminal tabs show only those numbers, and she misses the descriptive titles they had before.

Claude Code sets the tab title to one it generates from the conversation. Once a session gets a name through `/rename` or `--name`, the tab shows that name instead. The Boolean `terminalTitleFromRename`, which defaults to `true`, governs this switch. Setting it to `false` in any settings file keeps the generated title on the tab after naming:

```json
{
  "terminalTitleFromRename": false
}
```

Annika loses nothing by doing so, because the name itself still applies: `/resume <name>` and the session picker both find the session by its ticket number.